Keeping the tools that Claude receives unchanged partway through a conversation, even if the remote Model Context Protocol (MCP) server alters them, is done by pinning the server's tool list. The Claude Messages API's beta MCP connector allows this under two beta headers, `mcp-client-2026-11-21` and `mcp-client-2026-09-15`. A request should carry just one of them, since combining `mcp-client-2026-11-21` with another `mcp-client` header returns a 400 error. The pinned copy goes in the optional `tools` array on that server's `mcp_toolset`.